**A nightly cron that archives finished sessions: harmless?** *We don't delete anything in Claude Managed Agents, we'd only archive, so I consider it safe housekeeping.*

Archiving is one-way too. Both cleanup calls in the SDK's beta namespace are irreversible:

```
client.beta.sessions.archive(sessionId)
client.beta.sessions.delete(sessionId)
```

The first makes the session read-only, and no unarchive exists. The second is permanent. The better default is to do nothing after a run: a finished session that stays in place remains your debugging record in the Console session viewer. Skip the scheduled job, and call archive or delete only when the user who owns the session explicitly asks for it.